**Q: Ready to write my first MCP server for Claude. Where do I start, and are there SDKs?**

Treat the MCP documentation at https://modelcontextprotocol.io/docs as the source of truth for building Model Context Protocol (MCP) servers. These are the resources to start from:

- The open specification at modelcontextprotocol.io
- The TypeScript SDK: https://github.com/modelcontextprotocol/typescript-sdk
- The Python SDK: https://github.com/modelcontextprotocol/python-sdk
- Cloudflare hosting support with OAuth

Those cover the protocol itself. For Claude specifically, Anthropic's guide "Build an MCP server for Claude" lists the transports, authentication, protocol features and limits that Claude's client supports, so check it once you're ready to build.